Orchestration of sessions, the queue they wait in and the claude.ai interface stay on Anthropic's infrastructure even when an organization runs Claude Code cloud sessions on its own machines. Together these make up the Anthropic-hosted control plane. The part that relocates to your network is session execution, and the feature that relocates it is the self-hosted environment, an off-by-default public beta available on Team and Enterprise plans.